`anthropic.model_request` spans nested beneath an `anthropic.compaction` span are the place to read a compaction's model and token usage in Claude API OpenTelemetry traces after the beta. Any query in an observability platform that takes those values from the `anthropic.compaction` span itself should be migrated to the spans under it.